**I'm only trying to install someone else's plugin in Claude Code, and it stops on "Plugin archive integrity check failed". Is there anything I can do myself?**

Yes, one thing to try. The error means the downloaded zip's digest doesn't match the `sha256` pin in the plugin's marketplace entry, and the entry may have been corrected since your copy of the catalog was fetched. Refresh it inside a Claude Code session, using the marketplace's name:

```text
/plugin marketplace update <name>
```

Then retry the install. If the expected and actual digests still differ after the refresh, hold off on installing and ask the marketplace owner which file they pinned.